**Q: Does the initiating-coverage skill hard-code a risk-free rate of around 4% when it works out cost of equity? That was my impression.**

A: It doesn't. Task 3 (Valuation Analysis) of this skill in Anthropic's anthropics/financial-services repository uses the current 10-year Treasury yield and says to check the current rate. The 4.0-4.5% range appears only as an example, as of late 2024. That rate feeds CAPM, the capital asset pricing model:

```
Cost of Equity = Risk-Free Rate + Beta × Equity Risk Premium
```

Beta is the company beta from Bloomberg/FactSet or a peer average. The equity risk premium is 5-6%, described as the historical average. The skill's illustrative calculation is 4.2% + 1.3 × 5.5% = 11.35%.